**Q: I'd like to read the actual code of the official MCP libraries, but I don't know where it lives. How do I find the right repo for my language?**

Look on GitHub under the modelcontextprotocol organization. Each official Model Context Protocol (MCP) SDK has a repository there named after its language with `-sdk` appended: `typescript-sdk`, `python-sdk`, `csharp-sdk`, `go-sdk`, `rust-sdk`, `ruby-sdk`, `swift-sdk`, `java-sdk`, `php-sdk` and `kotlin-sdk`. Note that C# is spelled out as `csharp`. Two full addresses show the pattern:

```
https://github.com/modelcontextprotocol/python-sdk
https://github.com/modelcontextprotocol/csharp-sdk
```

The other eight repositories follow the same form, so the Go SDK is at github.com/modelcontextprotocol/go-sdk.